In Claude API tool use, `tool_result` is the content block that brings a tool's output back to Claude after a `tool_use` request. Its job is limited to carrying the data. Claude is trained to treat instructions that appear inside tool results as potentially untrusted third-party content, so a developer's own directions placed there may not be acted on. Those directions belong elsewhere: in a `user` turn after the block or, on supported models, in a mid-conversation system message.